**Paying with the cache or switching models**

Editing tools invalidates the tools, system and messages caches on the Claude API; editing the system prompt invalidates the system and messages caches. Supporting models avoid such edits by accepting a mid-conversation system message, a `{"role": "system"}` message appended to the conversation. Without that support, a developer either accepts the prompt cache loss from the edited level onward or migrates to a supporting model. Claude Sonnet 5 is a model that forces this choice, because the feature is not available on it.